**Questions to settle before using the Exotool plugin**

*What is Exotool for?*
Exotool is a plugin listed in the Claude plugin marketplace at claude.com/marketplace/plugins/exotool. Its listing says that users can build secure, full-stack PWAs, short for Progressive Web Apps, by describing them. The words "secure" and "full-stack" are the listing's own description of those apps.

*Does the connector have to be found separately?*
No. The Exotool connector comes with the plugin. Getting started means connecting that connector and then signing in.

*What if the user has never had an Exotool account?*
An account does not need to exist in advance. The sign-in page also lets a new user sign up for one.

*Can the app be seen while it is being built?*
Yes. Exotool provides a live preview, and every save updates it.

*Can every user deploy the finished app?*
Deployment depends on the plan. The listing states that the complete code can be deployed on plans that include deployment, so it describes that ability only for those plans.

*What should a user check, and when?*
Two checks follow from these answers. Before starting, a user either has an Exotool account ready or signs up on the sign-in page after connecting the connector. Before counting on deploying the complete code, the user confirms that the plan in use is one that includes deployment.